A tool with `type: "custom"` in a Claude Managed Agents agent's `tools` array is one that your application executes, not Anthropic. The entry carries a `name`, a `description`, an `input_schema` for its inputs, and a `permission_policy` object placed beside the schema:

```json
{
  "tools": [
    {
      "type": "custom",
      "name": "get_weather",
      "description": "Fetch current weather for a city.",
      "input_schema": {
        "type": "object",
        "properties": {
          "city": { "type": "string", "description": "City name" }
        },
        "required": ["city"]
      },
      "permission_policy": { "type": "auto" }
    }
  ]
}
```

Here `city` is a required string, and the tool uses the `auto` policy.